With a response deadline approaching, a paralegal at a logistics company hopes to walk away with a finished letter that pushes back on an overbroad request for records. The subpoena-triage skill in Anthropic's claude-for-legal repository, in its litigation-legal plugin, does not draft the final objections letter. What it produces is the objections framework: a table that lists each objection, such as relevance, burden, privilege or duplicative, with its legal basis, the categories it applies to and its strength. Every row requires `[SME VERIFY]` before it is asserted in writing, because of jurisdiction, rule currency and waiver risk. The letter itself is drafted by the user together with outside counsel, so the paralegal brings the framework to them. The skill file mentions a dedicated objections-draft skill only as a future item.